**I maintain a CMS, and I figured the Claude Security plugin's attack surface reduction stage would add its own gating framework to my code. Is that how it works?**

No. The completion checklist for Default Attack Surface Reduction, a stage of the plugin's attack-surface-analysis skill, says no gate brings a framework of its own. A gate, the patch that cuts off unused code, must either fix an ordering itself or use the platform's smallest native always-on mechanism, such as an existing option or a build flag. Gate patches must be drafted and adversarially reviewed. The checklist also requires a regression suite covering all basic default functionality, delivered as `regression.patch` with how to run it, and every gate is reported as unverified.